Anyone wanting to see what a productivity report built by Claude Code looks like, with telemetry metrics combined with issue data from the Linear MCP integration, can find a worked example in Anthropic's GitHub repository `anthropics/claude-code-monitoring-guide`. Its numbers and ticket names are illustrative sample data and do not record real outcomes for a team. The example is titled "Claude Code Productivity Report" and lives in the file `sample-report-output.md`.